**The trailing underscore on the typing method**

Porting a Python desktop driver to TypeScript changes one method name. Python implements the computer use tool's text entry as `type`; on the TypeScript SDK's beta class `BetaAbstractComputerToolset20260801`, you override `type_`. It receives a `BetaComputerTypeInput`, and `input.text` is the string to enter.

```typescript
protected override async type_(
  ctx: BetaToolsetCallContext,
  input: BetaComputerTypeInput
): Promise<void> {
  await this.display.type(input.text); // display is your own wrapper
}
```

The key-press method keeps its name, `key`. It takes a `BetaComputerKeyInput` and can call `display.press(input.text, input.repeat ?? 1)`. Implementing either tool makes the constructor raise a configuration error unless you supply `confirm` or disable the tools through `configs`.